"Classify this feedback:" is the entire instruction in the user message of Claude Platform's Python example for structured outputs, the feature that makes a response follow a schema sent with the request. The feedback text follows it. Field names appear only in the Pydantic class passed as `output_format`.

```python
from pydantic import BaseModel

client = Anthropic()


class Classification(BaseModel):
    category: str
    confidence: float
    tags: list[str]
    sentiment: str


feedback_text = "Great product, but the delivery was slow."
response = client.messages.parse(
    model="claude-opus-5-6",
    max_tokens=1024,
    output_format=Classification,
    messages=[{"role": "user", "content": f"Classify this feedback: {feedback_text}"}],
)
```